**Is the work item's `secret` optional for memory?**

*New here. My code spawns the worker per work item, and I haven't been passing the secret along. About to attach a memory store. Does it matter?*

Yes. On a self-hosted Claude Managed Agents worker (memory stores are in beta) with memory support enabled, a work item that arrives with no `secret` fails when its session has memory stores attached. The worker does not run the session without memory as a fallback. In C# and Go the field is spelled `Secret`.

Since your own code launches the worker, forward the work item's secret to it before you start listing stores in the session's `resources`.